A nightly maintenance job on a university lab's shared machine is supposed to clear unused Claude Code plugin dependencies. Priya, the lab's administrator, reads the log each morning and finds the same names listed again, with nothing deleted.

Her job runs `claude plugin prune`, which removes auto-installed dependencies that no installed plugin needs, but it runs with no terminal attached. When stdin or stdout isn't a TTY (an interactive terminal), the command requires `-y` or `--yes`. Without that flag it prints the list, adds this message, and removes nothing:

```text
Not a TTY — run `claude plugin prune -y` to remove.
```

Priya changes the scheduled line so that it skips the confirmation prompt:

```bash
claude plugin prune --yes
```